**I'm starting my first app on top of Claude. Is there a standard way to structure it, or does everyone just improvise?**

Most designs come down to a choice between two main architectural patterns: workflows and agents. In a workflow, you decide in advance on a series of calls to Claude, and that series solves a problem you already understand. In an agent, you hand Claude a set of basic tools and expect it to plan how to use them to finish a task.

Neither pattern wins everywhere. Each brings its own advantages and trade-offs, so they suit different scenarios. Workflows lean toward predictability and easier testing, while agents lean toward flexibility. The general recommendation is to build a workflow where you can and use an agent only when one is truly required.